# The environment of mcpdod

`mcpdod`, the connection daemon of the MCP Inspector's mcpdo tool (v2), starts with the environment of the `mcpdo` command that spawned it. That includes `MCP_INSPECTOR_SECRET_KEY`, if it was set there, and the daemon's own token in `MCP_INSPECTOR_DAEMON_TOKEN`. The daemon keeps these values for its whole lifetime, even after you change them in your shell. The stdio servers it starts receive less: a short allowlist (`HOME`, `LOGNAME`, `PATH`, `SHELL`, `TERM`, `USER` on macOS and Linux) plus their configured `env:`, snapshotted from the shell that ran `mcpdo connect`.